# How to Ask Claude to Plan Your Week from Outlook

**Step 1: Connect your workspace.** In the Claude app, open Settings > Connectors and find the Microsoft 365 connector. It lets Claude reach your Outlook calendar and email, along with SharePoint documents, OneDrive files and Teams conversations.

**Step 2: Write a request with three ingredients.** Tell Claude the dates to analyze, the places to search, and the format of the document you want back. For example:

```
Help me plan my upcoming week: October 21-25.
Using my M365 connector, look at my Outlook calendar and inbox.
Create an overview document of my must-dos, daily structure,
preparation I still need to do, blocks of time I need for deep work,
and email triage of high-priority vs can-wait.
```

**Step 3: Add your priorities.** Clear timeframes and priorities make Claude's search more effective. A bare "Plan my week" covers every meeting and email. "Plan my week, focusing on client meetings and budget proposal items" points Claude to the calendar entries and threads that should come first.

**Step 4: Reshape the result.** The first document is adjustable. In a follow-up message, ask Claude to make it more compact or more detailed, to change the styling, or to add information:

```
Refine the output to have tighter spacing so more content fits on one page.
Change the font and use Arial instead of Times New Roman.
For each meeting, add who's attending and their email address.
```

Claude restructures the document it created according to those instructions.